On Docker Compose, a session's `/workspace` volume in self-hosted Claude Managed Agents is named `<project>-ws-<session-id>`, which joins the project name and the session ID with `-ws-`. Kubernetes uses a different pattern, `workspace-<sandbox-name>`, built from the name of the sandbox instead of the session ID. These names identify the volume to mount read-only when a session's files have to be copied out.